Ingrid looks after the booking app for a chain of climbing gyms. A configuration value that the app reads from its environment has to change, and she also wants to move the app to a different level of computing resources on Render before the busy season.

Both changes are within reach of Render's official MCP server, the Render connector in the Claude marketplace, which lets AI apps and agents manage Render infrastructure through natural language. The server can update environment variables, and its tool for that is `update_environment_variables`. It can update compute plans as well. Ingrid can describe the variable she wants changed and the plan change she wants in plain words, and the updates are limited to the Render workspace that she has chosen.